A pull request bumps your dependency on Anthropic's Rust SDK to a newer minor release, still below 1.0. Treat it as an upgrade that might break your Claude API code: the SDK is in beta, and breaking changes are allowed in minor releases before version 1.0. The scheme that these version numbers follow is SemVer (semantic versioning), specifically in Cargo's definition of it.